A regional credit union runs Claude Enterprise, and its internal security team wants a nightly script that snapshots members, groups, plugins, connectors and the IP allowlist. The engineer's first draft selects a separate read scope for each API and keeps missing one.

An Enterprise Admin API key holds scopes, which are named permissions that decide what the key can call. One of them, `read:org_audit`, spans several APIs at once. A key with it can call:

* Every read endpoint of Admin API user management
* Every read endpoint of the Compliance API
* Every Plugins API `GET` endpoint
* Every Connectors API `GET` endpoint (in beta)
* The IP allowlist read endpoint (in beta)

The engineer asks the organization's primary owner, the only person who can create a key with this scope, to select `read:org_audit` for the snapshot script.